# How to prepare a Claude Desktop gateway deployment for February 16, 2027

This procedure is for administrators who run Claude Desktop through an LLM gateway and offer Auto mode, in which a safety check blocks actions it judges risky. Claude Code's built-in safety check stops for all organizations on February 16, 2027, at 18:00 UTC (10 AM Pacific Time), in Code sessions, tasks, and scheduled tasks. Finish these four steps before then so that the model provider behind your gateway can review actions instead.

1. **Let the provider's review pass through the gateway.** The review uses parts of both the request and the response, and the gateway has to forward them unchanged.
2. **Test every selectable model.** Run the Auto mode test on one device, once for each model your users can pick. A correct gateway isn't enough, because the provider has to run the review too.
3. **Turn Server-side Auto mode checks back on, if you turned the setting off.** After the test passes, set `inferenceGatewayAutoModeServerChecks` to `true` in every place where you set it to `false`. Users then quit and reopen Claude Desktop and start new sessions. If you turned it off to keep session details from your provider, remember that the review sends those details to both the gateway and the provider.
4. **Update Claude Desktop on every device** to 19.9903.1 or later. Once the built-in check has ended, Auto mode turns on older versions can fail with an error such as `Auto mode needs a newer version of Claude Code`. If you install Claude Code on SSH hosts yourself, update those hosts before the devices.